**`skills/get` returns a snapshot**

`skills/get` gives an MCP host a point-in-time snapshot of one Agent Skill's entry, exactly as an entry from `skills/list` is a snapshot. It reflects the skill as the server holds it at that moment. According to SEP-2640 (Skills Extension, created 2026-04-23, status Final), re-calling `skills/get` is how a host refreshes that skill's digests, the SHA-256 hashes of its files, without enumerating the catalog again.